**`ack`, `stop` and `heartbeat` on environment work (Anthropic Python SDK, beta)**

`ack`, `stop` and `heartbeat` are the three action methods that `client.beta.environments.work` provides for a single work item in the Anthropic Python SDK's beta namespace. Each sends a POST to `/v1/environments/{environment_id}/work/{work_id}` followed by `/ack`, `/stop` or `/heartbeat`. The first two return the `BetaSelfHostedWork`, while `heartbeat` has its own type, `BetaSelfHostedWorkHeartbeatResponse`. All three take `work_id` first and `environment_id` as a keyword; only `stop` and `heartbeat` accept further `**params`.

```python
# client: Anthropic Python SDK client; params: request parameters
client.beta.environments.work.ack(work_id, environment_id=environment_id)
client.beta.environments.work.heartbeat(work_id, environment_id=environment_id, **params)
client.beta.environments.work.stop(work_id, environment_id=environment_id, **params)
```